The setup script at a hotel-booking company ran fine earlier. After a break to sort out Google Cloud permissions, the engineer reruns the same commands for connecting the company's bucket, and they now come back with a 401 error.

The script calls the Admin API for customer-owned storage, the Enterprise Frontier Safeguards (EFS) beta feature that keeps a workspace's Sealed Safety Data in a bucket in your own cloud account. Those calls use an access token with the `org:admin` scope, and that token is short-lived. When a request returns a 401 error, get a new token.

The engineer obtains a fresh `org:admin` token for an account with the admin role, puts it in `ANTHROPIC_AUTH_TOKEN`, and sends the request again. This holds for Google Cloud Storage setup with cURL, the `ant` CLI and the Anthropic SDKs alike.